**"AWS means Messages tracing only", true for Claude Platform on AWS?**

*A colleague told me anything Claude on AWS gets OpenTelemetry for Messages calls and nothing more. We use Claude Platform on AWS and just started building with Managed Agents. Was he right?*

Not for your platform. Claude Platform on AWS has OpenTelemetry tracing available for two APIs, the Messages API and Managed Agents, and every model is supported on both. Your colleague was probably thinking of Amazon Bedrock and Amazon Bedrock (bedrock-runtime), where the Messages API is the only API listed with OpenTelemetry support. On Claude Platform on AWS, a traced Managed Agents session produces a span (one step in a trace) for each Sessions API request and a turn span for each agent turn.